Web Search is an optional Claude feature that adds current information from the web to gift planning. When it is enabled, Claude can do three things for a shopper: find specific products, check whether local stores have them available, and surface gift ideas based on current trends and reviews. In the new Claude experience, no toggle exists for the feature, and Claude searches the web when a search would help.